**Data Agent Kit Starter Pack: An Overview**

Data Agent Kit Starter Pack is a plugin that appears in the Claude marketplace on claude.com. It packages a specialized suite of skills for two audiences, data engineers and database practitioners, and both are people whose work runs on Google Cloud (also abbreviated GCP).

The marketplace listing describes the plugin as acting like an "expert assistant." A user works with it by writing natural language prompts, meaning requests in ordinary sentences, and does so inside whichever coding agent they prefer.

Four kinds of work fall within the plugin's skills, as the listing sets them out:

1. **Architecture.** The user can design complex data pipelines.
2. **Transformation.** Data can be transformed with dbt.
3. **Notebooks.** The plugin helps write Spark notebooks and BigQuery SQL notebooks.
4. **Orchestration.** End-to-end workflows can be coordinated across GCP's data ecosystem.

The first three areas each address one kind of task, while the fourth concerns a workflow taken as a whole, from start to finish. All four are reached the same way according to the listing: the practitioner states the request in plain language in the coding agent, and the Data Agent Kit Starter Pack plugin supplies skills specialized for Google Cloud data work.